A postdoc has spent a week designing small proteins meant to stick to a target, and her group leader, who was away at a conference, now has to judge the results cold. The binder-gauntlet skill in Anthropic's life-sciences GitHub repository, which designs and checks de novo miniprotein binders, includes a dossier template for this handoff. The deliverable has two parts: a markdown dossier and a per-design CSV. Three instructions apply throughout. The first is "Write for a reviewer who did not watch you work." The second is that numbers for controls sit beside numbers for designs, so the group leader sees both at once. The third is that every section ends with what it does NOT establish, which tells her where each line of evidence stops.